If the provider that handles model calls refuses the credential of a self-hosted Claude Managed Agents server, the server's readiness probe returns `503` for as long as the refusal lasts. That is the default behavior. The server checks the credential on a schedule, every `60s` unless `health.check_interval` says otherwise, and that setting can't be lower than `5s`. An operator who wants readiness to ignore a rejected inference credential changes `health.upstream_affects_readiness` from `true` to `false`.